At a camera shop, some visitors ask to see tripods under a price, while others want help deciding what kind of lens suits them. The developer building the shop's assistant on the anthropics/commerce-agents reference has a shopping flow for each, and `/add-commerce-flow` wires either one.

The `search-discovery` flow reads with `search_products` and `get_product_details`, and presents results with `present_products` and `present_comparison`.

The `purchase-research` flow adds `search_policies`, which supplies buying guides, alongside `search_products` and `get_product_details`. Its presentation tools are `present_guide`, `present_comparison` and `present_products`.

Both flows list `web_search` among their tools, but only when `enable_web_search` is set. The developer who wants the lens advice would type:

```
/add-commerce-flow purchase-research
```